**Walkthrough: three jobs for Postman's Agent Mode**

Agent Mode is the AI-native assistant in Postman, the API platform, and Claude models power it by default. It automates API workflows by reading, writing and reasoning across collections, tests, specs and code. Anthropic's case study of Postman describes three jobs that a developer can hand to it.

**Job 1: cover an endpoint.** The developer points Agent Mode at an API endpoint and has it generate a complete workflow:

1. It creates a Postman collection.
2. It writes tests.
3. It updates the OpenAPI spec.
4. It keeps everything versioned in Git.

**Job 2: build an app.** From a team's APIs, Agent Mode can generate a full-stack CRUD (create, read, update, delete) app, with both frontend and backend. The developer does not switch tools along the way.

**Job 3: debug a failure.** Agent Mode can run through this sequence:

1. It identifies the failed request.
2. It locates the error in the backend code.
3. It modifies and fixes the test.
4. It reruns the request to confirm a successful response.

**What it works from.** Full workspace context is what separates Agent Mode from a generic chatbot. It operates with the developer's collections, environments, tests and API history, plus the underlying code in native Git and filesystem workflows. In the words of Postman CEO Abhinav Asthana, "It connects model reasoning to real Postman operations like creating collections, updating tests, modifying specs, and working with Git and the filesystem."